**Reply to an account manager: why three customers need to approve again**

Hi Dana,

You asked why Linked billing treats three of our accounts differently. Linked billing is the beta Claude Platform OAuth feature that lets customers pay for their Claude usage in our product through their own Claude organizations.

Those three approved only `org:billing_attribution`, a scope that is now deprecated. We can bill them in just one way: as the operator service account, the identity that our back end uses. Their billing stops if either of two things happens. One is that their connection to our app ends. The other is that we turn off operator-only authentication, after which only customers' own access tokens can bill. We plan to turn it off, so they need their own tokens first.

The work runs in a fixed order:

1. Engineering enables `billing:attribution` and **Offline access** on our OAuth app's **Permissions** tab in the Claude Console.
2. Engineering verifies that the app has a default workspace, which is where requests made with a customer's own access token run.
3. The customer approves again. Our request asks for the scopes `billing:attribution offline_access`, and that approval is what gets them their own tokens.

Please hold your emails until we confirm the first two steps, because the app needs both permissions and the workspace before the approval.

When you write, tell each customer to expect the same approval they saw when they first linked. We reuse their existing user profile, and we don't unlink them beforehand.

Thanks,
Ravi